**How can I feed a canned Claude reply to my Rust function so the test result is predictable?**

Use the mock client in the Anthropic Rust SDK (in beta). It arrives with the `test-util` Cargo feature:

```bash
cargo add anthropic --features test-util
```

The type is `anthropic::transport::mock::MockHttpClient`. You queue a response on it, and then make calls through the client that it provides:

```rust
let api = MockHttpClient::new();
api.push_message(Message::mock("Approved"));

let message = api.client().messages().create(params).await?;
assert_eq!(message.text(), "Approved");
```

Here `params` is a `MessageCreateParams` value, and `Message` is imported from `anthropic::types::messages`. The mock also records the requests that it receives, and `api.last_request()` lets you check what your code sent.